A QA engineer named Bilal wants testers to click a link and find a three-step checklist waiting in Claude Code's input box. His draft has raw spaces and real line breaks pasted into the URL, and he is also tempted to include an entire log file.

The `q` parameter of a Claude Code deep link (a `claude-cli://` URL that opens a terminal session) holds the text to pre-fill in the prompt box. Its value must be URL-encoded, for example with `encodeURIComponent`, and line breaks in a multi-line prompt are written as `%0A`:

```text
claude-cli://open?q=Run%20the%20tests.%0AList%20the%20failures.%0ASuggest%20a%20fix.
```

The maximum is 5,000 characters, so Bilal leaves the long log out and keeps the checklist.